**Q: We're choosing between calling Amazon Bedrock directly and using our LLM gateway for Claude for M365. How do the network requirements compare?**

Both are third-party (3P) paths with Microsoft Entra ID sign-in, so they share the same always-required domains and differ in what they add.

Bedrock direct adds two. At `sts.amazonaws.com`, AWS STS trades the Entra ID token for temporary Bedrock credentials. At `bedrock-runtime.<region>.amazonaws.com`, inference happens; substitute your configured AWS region for `<region>`. Note that Bedrock direct does not support AWS GovCloud (US) regions.

The LLM gateway path adds your organization's own gateway URL, which is where the add-in sends inference requests.